`crc:master` is a Zoom classic OAuth scope, an app permission described as "View and manage sub account's CRC configuration", where CRC stands for Conference Room Connector. A single API is associated with it, Get participant identifier code. The scope is listed in the Conference Room Connector group of `classic-scopes.md`, a reference file in the oauth skill of the Zoom plugin published in the anthropics/knowledge-work-plugins repository.